A company sells a writing assistant to marketing agencies, and every agency uses Claude through the company's product. So far the developer has tracked who sent which request in a home-made log table. She now wants the integration code itself to represent each customer and tie requests to them.

The `claude-api` skill, an Agent Skill that gives Claude current reference material for the Claude API, offers a subcommand named `user-profiles` under its Messages API coverage. It changes your code to create user profiles and to attribute requests for the end customers who use Claude through your product. In this case the end customers are the agencies.

The subcommand is available in the skill bundled with the latest version of Claude Code, so she makes sure Claude Code is up to date, opens the project and types:

```text
/claude-api user-profiles
```